A managing director opens a draft deck on his tablet during a flight and squints at a market summary printed in white letters on a yellow box. The numbers are right, but he can barely read them.

The pitch-deck skill, found in the Pitch Agent plugin of Anthropic's financial-services GitHub repository, calls this anti-pattern "Inheriting Placeholder Contrast." It happens when a template's placeholder uses light text on a colored background, such as white on yellow, and the data is filled in while that color scheme is kept. The result is hard-to-read output.

According to the skill, placeholder colors are deliberately distinct because their job is to signal "replace me." They were never meant as the finished design. Production slides, meaning the finished slides that get delivered, typically use dark text on light backgrounds for body content.